**Worked example: answering the `/new-sdk-app` questions**

A developer who has Anthropic's agent-sdk-dev plugin, from the claude-plugins-official repository, wants a new Claude Agent SDK project and types:

```bash
/new-sdk-app customer-support-agent
```

The command instructs Claude to ask one question, wait for the reply, and only then ask the next, since this makes responding easier. Following those instructions, the exchange runs like this.

**Question 1, language.** "Would you like to use TypeScript or Python?" The developer picks TypeScript.

**Question 2, project name.** This one is not asked. The text after the command arrives as `$ARGUMENTS`, and when that value is provided it becomes the project name.

**Question 3, agent type.** The command says to skip this when the project name was sufficiently detailed. If Claude judges that `customer-support-agent` meets that bar, it moves on. Otherwise it offers three examples: a coding agent (SRE, security review, code review), a business agent (customer support, content creation), or a custom agent that the developer describes.

**Question 4, starting point.** The choices are a minimal "Hello World" example, a basic agent with common features, or a specific example based on the use case. The developer takes the specific example.

**Question 5, tooling.** Claude is to state which tools it plans to use and check that the developer wants them. Suppose the developer prefers pnpm over npm. The command requires Claude to respect that preference when it carries out the setup, and the same would apply to someone who favored bun.

With all the answers in, Claude's next instruction is to draw up the setup plan.